A game studio licenses Claude Desktop through Microsoft Foundry for its programmers. The studio's systems administrator, Luis, has been asked to leave the team with the coding tool only and to remove the conversational and Cowork parts of the app.

Setting `desktopHome` to `off` does this. That value turns off both chat and Claude Cowork in Claude Desktop and leaves Claude Code. Luis can deliver `desktopHome` through MDM or a bootstrap server. He should not leave it unset, because an unset `desktopHome` reads as `standard`, which turns on unified Claude, the mode that combines chat and Cowork in one message box and is on by default in current versions through Amazon Bedrock, Google Cloud, and Microsoft Foundry. The `off` value removes chat as well as Cowork, which suits this studio but would not suit a team that wants to keep chat.